**Q: We need to move our Slack Enterprise Grid's Claude Tag pairing to another Claude organization. How does that work, and do we lose anything?**

Yes, some data is lost, so plan for it. The Grid-wide pairing links the Grid to one Claude organization at a time, and an Owner in the organization that holds it must disconnect the Grid first. Disconnecting deletes Claude-side data for every workspace that the Grid-wide pairing covered. Messages Claude already posted stay in Slack. Once the Grid is disconnected, an Owner in the other Claude organization can pair it with an `enterprise_` code, which a Slack Org Owner or Org Admin obtains by sending `@Claude connect` with no other text.